Each time a detection engineer adds a restriction for her company's AI agents, some behavior she had never seen turns up afterward. She wants to know whether that is normal and how others cope. Philip Martin, Uber's Chief Information Security Officer, described a similar pattern in an interview Anthropic published on October 13, 2026. He ranked better understanding of emerging patterns as defenders' second priority for securing AI systems, after real-time detection and intervention. At Uber, he said, the work becomes a cycle. The team looks at trends in model behavior, in many cases with the assistance of LLMs, and discovers new behaviors as they appear. It builds safeguards against them back into the real-time platform. Then new behaviors emerge, "because constraints create new behaviors," and the team finds those too.